**The desktop app stopped letting a researcher in**

A postdoc on a Max plan opens the research app that she installed on her lab laptop months ago and finds that she can no longer get in. She wonders whether her subscription lapsed.

The date is the first thing to check. The standalone Claude Science desktop app has closed, and Claude Science is now in Claude. Access to the standalone app ended on December 16, 2026. Enterprise had a later date, January 8, 2027, so a colleague on an Enterprise plan kept access for a few weeks longer than she did.

To keep working, she uses Claude Science in Claude and follows the current Claude Science docs, because the pages about the old app are kept only for reference. Her saved work wasn't deleted when access ended, and she can add it to Claude at claude.ai/move-claude-science.